The logs of a crime-novel drafting tool show a repeating pattern within one chat. Each turn goes to `claude-opus-5` on the Claude API, gets declined, and is then answered by a second model. The router forgets what happened and starts from the first model every time.

Claude Platform's way to control this spend is to stay on the fallback model. After a fallback, which is a retry of a refused request on another model, send the conversation's later turns to the model that answered. In practice the developer stores that model's name with the conversation and routes by it.

Doing so saves an attempt that is likely to be declined again. That matters because a refusal can be billed and the retry is a separate charge added to it. The trade-off is that the conversation gives up Claude Opus 5 for those later turns.